**Quick one: how many ways can a request authenticate to Claude Platform on AWS, and does each one have its own endpoint?**

There are two methods, and they share an endpoint. The primary method is AWS IAM with Signature Version 4 (SigV4) request signing, in which your AWS credentials sign each request. The alternative is API key authentication. Both use the same base URL and the same request format, so the method you pick decides how the caller proves its identity and leaves the address and the request body as they are. A deployed service that signs with SigV4 and a laptop script that presents an API key can send identically shaped requests to the same URL on Claude Platform on AWS.